`tool_result` content in an async tool loop on the Claude Messages API should not carry a background tool's real output unchanged. That output, a test run's report for example, is untrusted, so the loop escapes its angle brackets before returning it to Claude. Anthropic's Python example returns a fixed summary from its stand-in tool and flags the step in a comment.

```python
# Real output is untrusted: escape its angle brackets.
return f"{package}: 227 passed, 1 failed (test_login)"
```